Manual or assisted? A first autonomous agent on Claude Platform can be set up either way. Doing it yourself means creating the agent, preparing an environment for sessions to run in, starting a session, and streaming what the agent sends back. The assisted route has Claude Code set up the Claude Managed Agents (beta) agent, and it begins with a slash command:

```text
/claude-api managed-agents-onboard
```